Free and low-cost legal tools reach Claude users through four MCP connectors, the integrations that let Claude interact with outside systems. Anthropic listed them under the heading "Public service" when it published "Claude for the legal industry." They serve licensed professionals facing state boards, civil litigants without attorneys, and people researching primary law and court records. The organizations behind them are BoardWise, Courtroom5, Descrybe and Free Law Project.